A holding company runs Claude through one parent organization with several subsidiaries beneath it as child organizations. Each month the controller emails every subsidiary to ask what it spent.

A single request to the Claude API can replace the emails. The Get Cost By Dimension endpoint (`GET /v1/organizations/analytics/cost`, in beta, header `anthropic-beta: analytics-usage-cost-2026-08-24`) supports a parent organization's report across its children. With `group_by[]=organization_id`, each row's `group.organization_id` is the UUID of the child organization the usage belongs to. When that dimension isn't in `group_by[]`, the field is null.

One exclusion affects the totals: the parent's report leaves out child organizations that have HIPAA readiness enabled. If the parent has children and all of them have it enabled, the request returns a 400 error. The call needs an Admin API key or a key with the `read:analytics` scope.